**Questions and answers about Claude for Manufacturing**

*What did Anthropic release, and when?*
Anthropic launched Claude for Manufacturing on November 12, 2026. It is a plugin made up of 17 skills, which run tasks and processes, and four connectors, which link Claude to a manufacturer's software. Manufacturers use it to draft quotes, quality reports and supplier requests from systems they already run, for work as varied as pricing a new job and diagnosing a stopped machine.

*Does it help with design?*
Yes, through the Autodesk Fusion connector. Starting from an engineer's existing model, Claude can generate variations, score each against the engineer's targets and draft a decision memo. The engineer can then compare more design options before choosing one.

*Can Claude act on a late delivery?*
Anthropic gives an illustrative example that uses Infor's own plugin for Claude, which is separate from Claude for Manufacturing. A steel shipment is two weeks late, so a buyer asks which customer orders are affected and how much steel other sites hold. After the buyer approves, Claude can release a purchase order to another supplier and reschedule the affected production in Infor.

*What governs Claude's access in that example?*
It follows the buyer's Infor permissions.

*How does a team begin?*
Users on Team or Enterprise plans install the plugin and tell Claude, "Set us up." Claude responds by asking which systems the team uses, testing the connectors and reporting which skills can't fully run yet.